To make sense of a customer interview that has just ended, a founder can sort what was heard into three groups: points that confirmed the startup hypothesis, points that challenged it, and points that came as a genuine surprise. The suggested method is to hand the interview notes to Claude and ask it to identify each group, repeating the step after every conversation. This debrief routine is advice from the Idea stage chapter of Anthropic's Founder's Playbook.